**Swapping the agent on a deployment that has async tools on**

*Our Claude Managed Agents scheduled deployment already runs with async tools. I thought model compatibility was validated once, when we enabled them. Can I point the deployment at a different agent without another check?*

No, it gets checked again. For a scheduled deployment, the model support check for async tools runs at two moments: when you turn `async_tools` on, and when you change the deployment's agent while the setting is on. Your swap is the second case.

It is the same check that a session create goes through. The API looks at the agent's model after any overrides and at the model of every predefined agent that the agent lists, even one that never starts. The advisor's model is left out of the check.